Landscape contractors who buy a garden-design app can ask its built-in Claude assistant anything and get free-form replies. The vendor has Legacy zero data retention (Legacy ZDR) on Claude Platform, and its developer wants the assistant on one of the supported Covered Models, the models that require data retention, while staying under Legacy ZDR.

Outsiders prompting the model for open-ended responses makes the app a promptable offering. It's also **Customer use**, so the data retention exemption from the Enterprise Frontier Safeguards (beta) application doesn't reach it. One route remains: accepting separate terms. The Verification Portal, Anthropic's application site, offers them after approval, once an organization is set to **Customer use**, a setting the vendor can't reverse by itself. The vendor must then give this access only to eligible customers. Asking for access without the terms isn't available to a company with a promptable offering.